The `/commit-push-pr` command in Anthropic's commit-commands plugin gives Claude four steps to perform, based on the current changes in the git repository:

```
1. Create a new branch if on main
2. Create a single commit with an appropriate message
3. Push the branch to origin
4. Create a pull request using `gh pr create`
```

Step one is conditional and applies only when the current branch is main. The commit step asks for exactly one commit, and the pull request is opened through `gh pr create`.